The income statement template in the `financial-statements` skill, from Anthropic's finance plugin, uses a standard multi-column format with six columns: Current Period, Prior Period, Variance ($), Variance (%), Budget Amount and Budget Variance ($). Amounts are in thousands unless otherwise noted. The template's header looks like this:

```
INCOME STATEMENT
Period: [Period description]
(in thousands, unless otherwise noted)

                              Current    Prior      Variance   Variance   Budget    Budget
                              Period     Period     ($)        (%)        Amount    Var ($)
```